**PHP: does the runner still record Claude's own turn after I call `pushMessages()`?**

No. In the beta tool runner of Anthropic's PHP SDK, which normally appends each turn to the conversation for you, calling `$runner->pushMessages()` flags the state as mutated, and the runner skips its automatic append for that turn. Recording the turn becomes your job, and it takes two messages in order: first the assistant message carrying Claude's content, then a user message carrying the tool results.

```php
$runner->pushMessages(
    ['role' => 'assistant', 'content' => $message->content],
    ['role' => 'user', 'content' => $toolResults],
);
```

Here `$message` is the current item from `foreach ($runner as $message)`, and `$toolResults` is the array of `tool_result` blocks you assembled. Call it only on turns where that array is non-empty.